The head of a research department wonders how often Claude searches the web for the company's staff, and her assistant has been asking colleagues to estimate it. Their organization is on a Claude Enterprise plan and already pulls the Claude API's legacy report, `GET /v1/organizations/analytics/usage_report`, with a key that has the `read:analytics` scope. The number is in every usage row, one level down.

The `server_tool_use` object holds server-side tool usage metrics, and its `web_search_requests` field is the number of web search requests made:

```json
"server_tool_use": {"web_search_requests": 10}
```

The assistant reads `server_tool_use.web_search_requests` from the rows in each time bucket's `results` array. In this example the row accounts for 10 web searches. For a new integration, `GET /v1/organizations/analytics/usage` replaces this legacy endpoint.